**I have one Skill for my own commit-message habits and another that belongs to a specific repo. Where does each one go so Claude Code sees it?**

The personal one goes in `~/.claude/skills/` and the project one goes in `.claude/skills/`. Custom Agent Skills in Claude Code are filesystem-based: each is a directory that contains a `SKILL.md` file.

```
~/.claude/skills/commit-messages/SKILL.md    (personal)
.claude/skills/release-checklist/SKILL.md    (project)
```

No API upload is involved. Once the directories are in place, Claude discovers the Skills and uses them automatically. Each `SKILL.md` needs YAML frontmatter with a `name` and a `description`, and the description must say both what the Skill does and when Claude should use it.